**I don't edit old messages, so why does Claude Opus 5.6 reject my thinking blocks?**

*I've been staring at this all afternoon. We never rewrite user messages, we only strip out empty thinking blocks to tidy the history. Could that really matter?*

It can. When a thinking block (the model's reasoning from an earlier response) is sent back, the API verifies that the system prompt, tools, and messages before it haven't changed. On Claude Opus 5.6, leaving an empty thinking block out of the history can fail that check. A change in an MCP server's tool list can fail it too. By default, the Messages API then returns a "bound to a different conversation" 400 error.

Keep the empty blocks in the history. When you need a new system prompt or different tools, apply the change in new conversations so that earlier turns stay unedited.